**Q: Am I right that even after rerunning noisy tasks, the single-agent-loop skill won't treat the answer as certain?**

Yes. Anthropic's single-agent-loop skill, in the single-agent-loop-kit repository, says more reps "make a small effect less likely, not impossible," so Claude has to say how many reps the answer rests on. A rep is one repeat run of an eval task. Once the rerun finishes, Claude compares the two rerun variants, one for the last kept system and one for the new change. It then reports each task over all of its reps on each side, with the first run included. Finally it checks in again with a recommendation to keep, fix or revert, and the person makes that call.